**Q: What message got DoorDash staff on board with coding agents?**

When Claude Code creator Boris Cherny asked in Anthropic's Office Hours interview whether managers were eager, DoorDash co-founder and CTO Andy Fang said the message that really landed was one of investment. The company told people it was there to invest in them by giving them token budgets and tools to play around with, explore coding agents, and get those agents working well for them. He added that managers in particular started to understand once they had played with the tools. Fang qualified the result: he would not say DoorDash was perfect by any means, but it was getting people to go along the curve.